A podcast producer who codes his own tools wants his Windows app to know when it has entered a Zoom call, when the call is over, and when joining went wrong. Nine callbacks are listed, and he asks where the real logic goes.

It goes in `onMeetingStatusChanged(MeetingStatus status, int iResult)`, a method of `IMeetingServiceEvent`, the Zoom Meeting SDK's meeting event interface. It fires when the meeting status changes: joined, ended, failed and so on. The Virtual Method Implementation Guide in the partner-built Zoom plugin, in Anthropic's knowledge-work-plugins repository, notes that most apps only care about this method. A shortened form of its example switches on the status:

```cpp
void MeetingServiceEventListener::onMeetingStatusChanged(MeetingStatus status, int iResult) {
    switch (status) {
        case MEETING_STATUS_INMEETING:
            std::cout << "[MEETING] Status: IN MEETING" << std::endl;
            break;
        case MEETING_STATUS_FAILED:
            std::cout << "[MEETING] Status: FAILED (Error: " << iResult << ")" << std::endl;
            break;
    }
}
```

The other eight methods still have to be implemented on Windows.